The engineering-lead pattern in Claude Managed Agents (beta) is a multiagent workflow of edit, delegate, verify, fix and re-test, run by one coordinating agent. The lead first makes the code change itself. It then sends work to three reviewers and a test writer in parallel. When reports arrive, it merges and de-duplicates the reviewers' findings, checks each against the code before acting on it, applies the fixes and has the test writer re-run. Design decisions and the final summary are never delegated.